# Questions administrators ask about requiring Bash sandboxing in Claude Code

Bash sandboxing has the operating system restrict where Claude's shell commands write and which servers they reach. Managed settings are the organization's policy for requiring it.

**Once the policy is deployed, who can still loosen the sandbox?**
Developers can, through `~/.claude/settings.json` or the `--settings` flag. Repositories can too, through `.claude/settings.json` and `.claude/settings.local.json`. Managed settings can lock some of these settings, not all of them.

**Can developers exclude more commands than we listed?**
Yes. `excludedCommands` accepts developer entries on top of the managed ones. Five other keys in the `sandbox` object work the same way: `filesystem.allowWrite`, `filesystem.ask`, `network.allowUnixSockets`, `network.allowMachLookup` and `ignoreViolations`.

**Is `filesystem.allowWrite` the only way to add a writable path?**
No. A developer can also give sandboxed commands more places to write with `Edit` allow rules, the `permissions.additionalDirectories` setting or the `--add-dir` flag.

**All outbound traffic on our network goes through a corporate proxy. Does sandboxed traffic follow it?**
It does once `HTTPS_PROXY` or `HTTP_PROXY` is set as an environment variable with an `http://` or `https://` URL. The sandbox network proxy compares each host with your allowed and denied domains, then forwards the allowed traffic through the corporate proxy.

**Why did Claude's iOS Simulator tools turn off after the rollout?**
On Claude Desktop v5.1231.0 or later, Anthropic's example sandboxing policy can turn them off, depending on where it is deployed. Setting `allowMobileSimulatorToolsOutsideSandbox` to `true` keeps them on, with the consequence that builds and apps Claude starts through these tools run outside the sandbox.